# How to draft engineering performance reviews in Claude Cowork

Claude Cowork can give an engineering manager one grounded review draft for each direct report, with evidence linked and the text written against the manager's own career framework.

**1. Connect your tools.** Connectors let Cowork work directly with your systems, and you control their permissions and access. Set them up under Customize → Connectors:

- **GitHub** pulls each report's merged PRs, the reviews they gave and the incidents they responded to over the period.
- **Slack** surfaces threads where they led, unblocked a teammate or drove a decision.
- **Linear** is optional. It lists the projects and epics they shipped and the cycle outcomes they owned.

**2. Prepare a working folder.** Drag your career framework, the review template, last cycle's reviews and your team roster into one folder, such as `Reviews / 2026-Q1`, and point Cowork at it. Cowork reads the framework from this folder and writes one draft per report back to it. If you create a Cowork project from the folder, your framework and your writing voice stay attached.

**3. Send the prompt.**

```text
I'm writing quarterly reviews for my reports. For each engineer in my team list, draft the review in our framework with evidence linked for every claim, drawing on their work this quarter and their last review's growth areas. Flag where I need to add my own judgment; do not write the rating.
```

**4. Finish the drafts yourself.** Open each draft in the folder, add your judgment at the flagged places and write the rating.